# EFS model support sorted by generation

Splitting Claude models into 5.x and 4.x versions is a quick way to audit a product before offering Enterprise Frontier Safeguards (EFS) to customers. EFS for customer traffic is in beta on the Messages API. It requires Anthropic's approval, and it keeps eligible customers' safety data in a bucket that the offering company or the customer holds.

The table shows the models supported on the Claude API and on Claude Models on Google Cloud (Anthropic managed).

| Family | 5.x versions | 4.x versions |
| --- | --- | --- |
| Claude Fable | 5.2, 5.1, 5 | None listed |
| Claude Opus | 5.6, 5.5, 5 | 4.8, 4.7, 4.6, 4.5 |
| Claude Sonnet | 5.6, 5.5, 5 | 4.6 |
| Claude Haiku | 5.5 | 4.5 |

The 5.x column holds ten models and the 4.x column holds six, for a total of 16. Fable, Opus and Sonnet contribute three 5.x versions each, while Haiku contributes one. Opus supplies four of the six 4.x entries.

This table describes the middle of three coverage levels. Claude Platform on AWS has the broadest wording, "All models". Amazon Bedrock (bedrock-runtime) and Claude Models on Google Cloud (Google managed) have the shortest list, which equals the table's first row: Claude Fable 5.2, 5.1 and 5. No 4.x model is listed for those two platforms.

To audit a product, find each model's family and exact version in the table. Claude Sonnet 5.5 and Claude Opus 4.8 both appear, so both can serve EFS customers on the two 16-model platforms.